Server-side fallback on the Claude API is usable on streaming and non-streaming requests alike. The feature, in beta under the `server-side-fallback-2026-07-01` header, retries a request on another model when a safety classifier refuses it. Streams have some specifics. The `max_tokens` of each attempt, meaning each run on one model, caps only that attempt's output, so the total across a stream can be higher. With the tool runner, fallback works without streaming, while a stream can fail after a fallback.